# Assertions in Claude Code mod tests

A Claude Code mod is tested with `claude plugin test`, which runs the plugin's `.test.ts` files with no session, sign-in or network. Each file imports the test kit from the `claude-code/testing` module, and the kit's `expect` function checks results.

An assertion follows the value under check. The value goes inside `expect(...)`, and an assertion such as `toBe`, `toEqual` or `toHaveLength` is chained after it. Inserting `.not` ahead of the assertion checks the opposite.

```typescript
expect(answer.text).toBe('ok')
expect(answer.text).not.toBe('')
```

The kit's `expect` has its own set of assertions, so a name should be confirmed before it is used. The complete list is in the types for your build: search `claude-code/index.d.ts` for `type Matchers`.

Promises have their own form. To check what a promise settles with, `.resolves` or `.rejects` goes immediately after `expect(...)`, the assertion comes next, and the whole line is awaited:

```typescript
await expect(promise).rejects.toThrow()
```

Assertions can also sit inside stubs. A stub is a function passed to `on` that answers a call or event in Claude Code's place. When an `expect` fails inside a stub or hook that was passed to `on` as a plain function, rather than as an async generator, the test fails. The engine skips that hook, and the failure output identifies it with wording such as `in the test's store.set hook`. That name tells you which stub held the failing check.